An infrastructure automation team uses Claude Code mostly for operations work, and its lead suspects that auto mode's classifier, which reviews tool calls in place of routine permission prompts, knows nothing about the team's setup.

The context slots of `autoMode.environment` supply that background. There are twelve: Organization, Primary use of Claude Code, Cloud provider(s), Repository visibility, Internal sharing / snippet hosting, Org-specific CLIs, Secrets management, CI/CD deploy targets, Network posture, Host containment (Claude Code v2.1.257 or later), Protected deployment namespaces / environments, and Data retention / declassification.

Each one defaults to `None configured` or to a conservative assumption. Primary use defaults to software development, and Protected deployment namespaces / environments falls back to the Sensitive remote targets default until the namespaces are named. The lead corrects the first assumption:

```json
{
  "autoMode": {
    "environment": [
      "$defaults",
      "Organization: Acme Corp. Primary use: infrastructure automation",
      "Cloud provider(s): AWS, GCP"
    ]
  }
}
```